**What exactly is a plugin in Cowork?**

A plugin in Cowork is a bundle. Anthropic announced plugin support for Cowork as a way to package any skills, connectors, slash commands, and sub-agents together into one unit. The purpose of the bundle, as Anthropic describes it, is to turn Claude into a specialist for a particular role, a particular team, and a particular company. Those four kinds of component are the building blocks, and the person who makes the plugin picks which skills, connectors, slash commands, and sub-agents go into it.